To find the Claude models with preserved thinking (the rules for which returned thinking blocks stay usable) everywhere, compare the two shortest lists. Amazon Bedrock includes Claude Fable 5.1, which Microsoft Foundry (hosted on Azure) lacks, and the Azure hosting includes Claude Sonnet 5.6, which Amazon Bedrock lacks. Their overlap also appears on the Claude API, Amazon Bedrock (bedrock-runtime), Claude Platform on AWS, both Google Cloud offerings, and Microsoft Foundry (hosted on Anthropic). It consists of Claude Haiku 5.5, Claude Sonnet 5.5, and Claude Opus 5.5.